Troubleshooting is the final section of the generated skill template in the data-context-extractor skill, from Anthropic's data plugin (anthropics/knowledge-work-plugins). It has three parts: Common Mistakes, Access Issues and Performance Tips. The first two are laid out as follows:

```markdown
### Common Mistakes
- **[MISTAKE_1]**: [EXPLANATION] → [CORRECT_APPROACH]

### Access Issues
- If you encounter permission errors on `[TABLE]`: [WORKAROUND]
- For PII-restricted columns: [ALTERNATIVE_APPROACH]
```